**Q: Total beginner here. What do I click to set up a brand-new project in Claude Code, and how big should one project be?**

In a browser, open claude.ai/code/projects/browse. In the desktop app's Code tab, select **Projects** instead, which may be in the left sidebar, in the sidebar's **More** menu, or among the tabs of **Your library**. From there, select **New project** or **New**, fill in the dialog, and click **Create project**. The project's conversation then opens with a message box where you describe work for Claude. As for size, aim at one stream of work that you'll keep adding to, for example everything needed to keep a single API under its latency target. Projects are in public beta.